A nightly benchmark for a chess-commentary bot is meant to run against Claude models without anyone editing a text file of names. The C# script should also print details for the bot's production model, `claude-opus-5-6`, at the top of its report.

Both jobs belong to the Models API, which the Anthropic C# SDK exposes on `client.Models`. Awaiting `List()` returns a page. Calling `Paginate()` on that page gives a sequence to consume with `await foreach`, and each item has an `ID`. When the ID is already known, `Retrieve` fetches that single model.

```csharp
var page = await client.Models.List();
await foreach (var m in page.Paginate()) { Console.WriteLine(m.ID); }
var one = await client.Models.Retrieve("claude-opus-5-6");
```

The loop supplies the IDs for the benchmark run, and `one` holds the production model for the report header.